An IT trainer, Gareth, wrote a handout from his desktop browser telling staff to "pick Manual" before starting a task with Claude. A nurse manager trying it on her iPhone says she can't find that exact label, and an admin reports different wording in the admin settings too.

All three are looking at the same two permission modes, the setting that controls when Claude asks before it acts. In Claude Cowork, the mobile apps, and admin settings, **Auto** is named **Automatically approve** and **Manual** is named **Manually approve**.

Gareth's handout should list both names. The nurse manager taps **+**, then **Permission** (possibly under **More**), and chooses **Manually approve**, so Claude asks before using new tools or opening new sites, though connector tools set to **Always allow** can still run unprompted. **Automatically approve** lets Claude continue without asking about each step.